**How many times Claude Code retries a failed request**

Ten is the default retry limit for a failed API request in Claude Code, and fifteen is the ceiling on that limit under normal configuration. The variable that holds this limit is `CLAUDE_CODE_MAX_RETRIES`. An exception applies to sessions that have `CLAUDE_CODE_RETRY_WATCHDOG` set, where Claude Code uses a higher default and places no cap on the value.